**A session that dies when the customer switches apps**

A tester at an airline, Amara, files a bug: during a Zoom support session in the iPhone app, she leaves to look up a booking number in her email, and on her return the session is broken.

This symptom is listed as "App Background/Foreground Breaks Session" on the iOS Common Issues page in the contact-center skill of the Zoom plugin for Claude, a partner-built plugin in anthropics/knowledge-work-plugins. The page says the cause is that app lifecycle callbacks are not forwarded to the SDK. These callbacks are the calls an app receives when its state changes, such as moving between background and foreground.

The fix given on the page is to wire the app delegate lifecycle methods to `ZoomCCInterface`. Amara adds this to her report, so the developer who takes the bug can check whether the app delegate's lifecycle methods are connected to `ZoomCCInterface`.